`outputFormat` is the `query()` option in the TypeScript Claude Agent SDK that asks a tool-using agent for validated JSON. It takes `type: "json_schema"` and a `schema`; below, `todoSchema` stands for a JSON Schema object describing TODO comments. The loop iterates with `for await` and reads the data only from a result message whose subtype is `success`, whose `is_error` is false, and which has `structured_output`.

```typescript
import { query } from "@anthropic-ai/claude-agent-sdk";

try {
  for await (const message of query({
    prompt: "Find all TODO comments in this codebase and identify who added them",
    options: { outputFormat: { type: "json_schema", schema: todoSchema } }
  })) {
    if (message.type === "result" && message.subtype === "success" && !message.is_error && message.structured_output) {
      console.log(message.structured_output);
    }
  }
} catch (error) {
  console.error(`Session ended with an error: ${error}`);
}
```